Henrik's data pipeline code lives on a cloud VM, not on his laptop. He has been copying files back and forth to work on them with Claude Code, and long tasks stop when he shuts the lid to catch a train.

Claude Code SSH sessions match both problems. They run Claude on a machine you can log in to with `ssh`, such as a dev box or a cloud VM, and they are best for code on a remote machine or for tasks that can keep running after you close your laptop.

Henrik adds an SSH connection in Claude Desktop. He then starts a session from the **Code** tab and picks the VM as the remote machine. Claude works where the code already is, with no copying to the laptop.